Picture a code change that touches far more files than three reviewer subagents can cover, with every file needing the same concurrency review. That is one step repeated over many items, a shape it shares with verifying many sources against each other or working through documents by the hundreds. In a Claude Managed Agents multiagent session (beta), the coordinator agent can take on such work by starting a dynamic workflow run, and its `system` prompt should say when to do so.